Reusing a Claude API request saved as JSON, whether in a database, by middleware or from an earlier call, takes two steps in the Anthropic Go SDK, because unmarshaling alone can drop values. Begin with `params.UnmarshalJSON(b)` to make the fields readable. Follow with `param.SetJSON(b, &params)` (SDK v1.20.0 or later) so the original bytes stay attached. The `param` package is imported from `github.com/anthropics/anthropic-sdk-go/v2/packages/param`.

```go
// b holds the stored JSON
var params anthropic.MessageNewParams
if err := params.UnmarshalJSON(b); err != nil {
	panic(err)
}
param.SetJSON(b, &params)

b2, _ := json.Marshal(params)
fmt.Println(string(b) == string(b2)) // true
```